A product with a specific voice may read differently after a model change, since long-form prose style can shift from one model to the next. Direct and opinionated writing, few emoji, and little phrasing aimed at validating the user make up the baseline that Claude Opus 4.8 tends toward. Check your existing style prompts against that baseline again if your product depends on a particular voice.